**Q: My understanding is that the fixture shows in the anthropics/commerce-agents ticketing demo won't end up in the past, even if I run it months from now. True?**

True. The shows in the ACME Tickets entertainment demo are dated as of the `dates_anchored_to` value in `data/catalog.json`. At boot, `shift_event_dates` in `api/mock_ticketing.py` moves them forward so that they stay ahead of the clock. The shift is made in whole weeks, so a show keeps its day of the week. The function moves more than the show dates: the pacing book and the order lines that name those shows are shifted along with them.